A remote MCP (Model Context Protocol) server is hosted on the internet, which lets chat in the Claude app on the web and on phones reach it. Hosting takes a little more work up front. A local MCP server runs on one person's computer instead. Claude Code and the Claude desktop app can use a local server, but chat on the web or on a phone cannot.